A developer building a travel booking assistant has 300 tool definitions that Claude loads only when needed. To cut repeat costs, she adds a cache marker to the last tool in the array, and the request comes back with a 400 error.

Her setup uses the Claude API's tool search tool, which lets Claude search a tool catalog and load definitions on demand. Tools that wait to be discovered are marked `defer_loading: true`. The last tool in her array is one of these, and a deferred tool can't also carry `cache_control`, the field that sets a prompt cache breakpoint. The API rejects that combination with a 400.

The fix is to remove `cache_control` from the deferred tool and place the breakpoint on a non-deferred tool, such as a frequently used flight lookup tool that stays loaded up front.